# Worked example: the first round trip of a Claude expense agent

The Claude Cookbook's programmatic tool calling tutorial (November 24, 2025) asks Claude which engineering team members exceeded their Q3 travel budget. Its first run uses traditional tool calling, in which the application executes each tool and returns the output in a follow-up request. This is the opening exchange, written with the Anthropic Python SDK.

**The request.** With `MODEL = "claude-sonnet-4-6"`, the question in `messages` and the tool definitions in `tools`, the call is:

```python
response = client.beta.messages.create(
    model=MODEL,
    max_tokens=4000,
    tools=tools,
    messages=messages,
    betas=["advanced-tool-use-2025-11-20"],
)
```

**The response.** In the recorded run, `claude-sonnet-4-6` stopped with `tool_use` and returned two content blocks. The first was a short text saying that it would start by getting the list of engineering team members. The second was a tool use block for `get_team_members` with the input `{"department": "engineering"}`, the ID `toolu_01LuouuJYp1sSvBe2Du7EG7v`, and a caller displayed as "model (direct)". A `tool_use` response can therefore hold prose alongside the call.

**The tally.** That response showed 1,859 input tokens and 85 output tokens, 1,944 in total. The loop adds both numbers to a running sum after every request, and it also counts API calls and times the run with `time.time()`:

```python
total_tokens += response.usage.input_tokens + response.usage.output_tokens
```

**The reply.** After the application runs `get_team_members`, the function's return value, `result`, is converted with `str()` and placed in a `tool_result` block. The `tool_use_id` field repeats the ID of the call being answered:

```python
{
    "type": "tool_result",
    "tool_use_id": "toolu_01LuouuJYp1sSvBe2Du7EG7v",
    "content": str(result),
}
```

Working code reads that ID from `block.id` on the tool use block.